A macOS app that needs PCM audio and YUV video frames from Zoom subscribes to each in Swift. Audio comes through `subscribeAudioRawData`, whose closure reads `getBuffer()` and `getBufferLen()`, while frames for one user come through `subscribeVideoRawData(forUser: userId)`.

```swift
rawDataCtrl?.subscribeAudioRawData { audioData in
    let buffer = audioData.getBuffer()
    let length = audioData.getBufferLen()
}
```

In the Zoom plugin's Raw Recording guide, both methods are called on `rawDataCtrl`, the raw data controller created by `let rawDataCtrl = ZoomSDK.shared().getRawDataController()`.